Ingrid maintains a skill called `house-style` for her publisher's editing agent. Her copyediting subagent needs that guidance from its very first step, so she has been copying the skill's text into the subagent's system prompt. She also worries that naming one skill would lock the subagent out of the others.

The Python Agent SDK covers both points with the optional `skills` field of `AgentDefinition`, the dataclass that configures a subagent. It takes a list of skill names to preload into the agent's context at startup. Skills left off the list remain invocable through the Skill tool.

```python
from claude_agent_sdk import AgentDefinition

copyeditor = AgentDefinition(
    description="Copyedits manuscript chapters",
    prompt="Copyedit the chapter you are given.",
    skills=["house-style"],
)
```

With `house-style` preloaded, the duplicated text can come out of `prompt`, and her other skills stay reachable.